**How people get an MCP server into Claude**

After building and testing an MCP (Model Context Protocol) server, a developer chooses how users will reach it. If a user or an organization Owner should simply enter a URL, the route is a custom connector. If people should discover the server in Claude, it is published in the directory once Anthropic approves it. If the server should arrive along with skills, it goes inside a plugin. These are the three ways to add a server to Claude as a connector.